Unauthorized-practice concerns come up when an AI tool replaces a lawyer instead of working under one. Anthropic's perspective for legal teams using Claude (as of June 2026, not legal advice) is that one practice avoids those concerns and also makes privilege and work-product protection stronger. Claude's output should serve as the attorney's draft, never a stand-in for advice, which is achieved by keeping a lawyer visibly directing the work.